One public URL receives event notifications for every company using Aisha's Zoom Marketplace app. Reviewing a teammate's pull request, she asks two things: how does the app reject a request it can't trust, and how does it know which customer a notification belongs to?

The multi-tenant webhook pattern in the Zoom plugin's Marketplace Publishing & ISV Guide answers both, in that order. A webhook is an HTTP request carrying an event, received here at `/webhook`.

```javascript
app.post('/webhook', async (req, res) => {
  // Verify signature first
  if (!verifyWebhookSignature(req)) {
    return res.status(401).send('Invalid signature');
  }
  
  const { event, payload } = req.body;
  const accountId = payload.account_id;
```

The signature check comes before anything else, and a failure ends the request with status 401 and the text "Invalid signature". Only after it passes does the handler read `event` and `payload` from the request body. The value `payload.account_id` identifies the customer, and the handler routes the event by it.